**My agent's instructions say to run `go env -w GOPRIVATE=go.example.com` first. Why doesn't that help the Go tool I listed for preinstall?**

The order of events rules it out. In a Claude Managed Agents cloud environment (beta) with `limited` networking, the `packages` field installs its entries before the agent uses the sandbox. Go modules listed there are therefore fetched before the agent can set `GOPRIVATE` or `GONOSUMDB`, the two settings that skip verification against `sum.golang.org`.

Take the module out of `packages` if its host is outside Anthropic's list of well-known public hosts. Add its host, and any host storing its code, to `allowed_hosts`, then let the agent set `GOPRIVATE` and install it during each session. Because verification is skipped, do this only for hosts you trust.